### Finding files by path pattern in the Python Agent SDK

Locating files whose paths match a glob pattern, such as the Python files in a folder, is the job of the `Glob` tool in the Python Agent SDK. Only `pattern` is needed, and leaving out `path` makes the search use the current working directory. In the result, `filenames` holds the paths and `durationMs` tells how many milliseconds the search took. Treat `numFiles` as the count of paths handed back, since truncation is applied before that number is taken.

```python
{
    "pattern": "*.py",
    "path": "/home/dev/project/src",
}
```